**Worked example: configuring two specialized agents**

Suppose a team is building a multi-agent system with a financial analysis agent and a customer support agent, applying the advice in Anthropic's guide "Building effective AI agents."

**Step 1: pick a model for each.** The guide frames model choice as a balance of capabilities, speed and cost. Complex financial analysis, like multi-agent coding frameworks, calls for the most capable model available, so the financial agent gets that. If the support agent processes thousands of straightforward tickets, a lighter and faster model will do equally well at a fraction of the cost. The same holds for extracting data from forms.

**Step 2: select shared building blocks.** Under the guide's modular composition pattern, the system might keep web search, database queries and email composition as separate modules, alongside prompt templates for roles or for analytical, creative and technical reasoning styles. The team defines each agent quickly by choosing from these predefined resources, for example an analytical template for the financial agent.

**Step 3: assign Agent Skills.** Skills are modular packages of specialized knowledge, workflows and tool integrations. The guide recommends them for domain expertise (financial analysis, legal review, scientific research), refined organizational workflows, integrations with databases, APIs and internal systems, and industry-specific best practices and compliance requirements. In a multi-agent system each agent is configured for its specialization, so the financial agent might use risk assessment skills while the support agent uses CRM integration skills.

**Step 4: maintain them.** The team can revise a Skill without rewriting either agent's logic and can share it with other agents. Had the team built a single agent instead, Skills would extend that agent's baseline capabilities.